A grant-writing tool for community theatres starts each agent run by sending a short instruction. The developer now plans to add a second opening event right after it, holding the criteria that the finished application must meet.

Claude Managed Agents does not work that way. A session is kicked off with one of two events, and never with both. `user.message` carries plain text for the agent. `user.define_outcome` carries a description of a deliverable together with a rubric, the list of criteria that the work is graded against.

A grant application is a single checkable deliverable, like a report, an artifact or a PR, and for that kind of job `user.define_outcome` is the default choice. The developer drops the opening message and puts the instruction in the outcome's `description`. In the TypeScript SDK, either event is sent through `client.beta.sessions.events.send(session.id, { events })`.